**Keeping `.env` files unreadable inside an allowed region on macOS**

When the Claude Code sandbox on macOS allows reads in a region but certain files there should stay off limits, a pattern like `**/.env` can deny them. Since version 2.1.236 (August 19, 2026), the denial wins over the surrounding allowance, extends to everything inside a matched directory, and survives a rename of the denied file. The mechanism is the sandbox's wildcard read-deny rule, and the change was reported for macOS.